**Q: How does the dcf-model template get from revenue to NOPAT?**

The income statement template in the dcf-model skill of Anthropic's financial-services repository, used for discounted cash flow (DCF) models, starts with Revenue and Gross Profit. Operating expenses follow in three lines, S&M, R&D and G&A, each projected as a percentage of revenue; S&M in the 2024E column, for example, is `=E29*0.15`, where row 29 is revenue. EBIT is gross profit minus total OpEx (`=E33-E39`). Taxes are EBIT times the tax rate held in `$E$24` (`=E41*$E$24`). NOPAT, net operating profit after tax, is EBIT minus taxes (`=E41-E43`).